**Q: Where does Claude Tag setup start? I only see "View setup guide" and "Go to chat".**

Setup for Claude Tag, which is Claude working in your team's Slack channels, begins at `claude.ai/admin-settings/claude-tag`. An account that can run it sees a **Start setup** button there, or **Resume setup** if setup was started earlier.

When the page shows **View setup guide** and **Go to chat** instead of **Start setup**, the account you're signed in with can't run setup. Running it requires the Owner role in the Claude organization being set up, and that organization has to be on a Team or Enterprise plan. If you aren't an Owner there, ask one to run setup or to promote you.